**Q: My TypeScript MCP server is on npm, and the MCP Registry rejects it with "Registry validation failed for package". What does it want from an npm package?**

It wants the ownership-verification marker, which for npm is a property called `mcpName` in `package.json`. The value must match the `name` property in `server.json`, the metadata file that `mcp-publisher publish` sends to the Registry.

If `server.json` contains this line:

```json
"name": "io.github.my-username/weather"
```

then `package.json` needs this one:

```json
"mcpName": "io.github.my-username/weather"
```

When you see that error, confirm that `mcpName` is present and that the two strings are the same. This marker is specific to npm, and other package types verify ownership differently. The MCP Registry is in preview at the moment.